Finding `caSecret` or `serverCertSecret` in the Helm values of a Claude Enterprise MCP tunnel means you should not delete the stored certificate authority (CA) and rerun setup. Those values show that a CA and key, or a server certificate, were supplied, and each case has a procedure of its own. Only an install that received no certificate qualifies for "Replace the CA that setup created", whose commands run in the cluster or on the Docker Compose first host.